Linking under the wrong Anthropic organization is a mistake that a platform can't reverse by itself, so look at the signed-in organization before connecting a Google Cloud project for Enterprise Frontier Safeguards (EFS), in beta. The connection starts from **Linked accounts** and **Link account**, where you choose **Google Cloud** and type the project ID. After running the gcloud commands shown and clicking **I've granted access**, you choose **Customer use** and press **Verify**. All of this happens in Anthropic's Verification Portal at portal.anthropic.com.